**Our Claude API agent adds a big pile of content blocks between calls. Nothing earlier in the conversation gets edited. Could the volume alone affect prompt caching?**

It could. When the API looks for a cached prefix, it scans back only about 20 content blocks from a breakpoint, the marker that ends the cached portion of the prompt. A busy agent loop that appends more than roughly 20 blocks between calls can therefore move past the range that lookup covers. This is a case for explicit breakpoints: in place of the single sliding breakpoint that auto caching provides, you set up to four `cache_control` markers yourself. Log `usage.cache_read_input_tokens` on each response to check whether your loop is still reading from the cache.